A contract-drafting tool written with the Python SDK reserves part of each response for reasoning, and its developer wants the smallest edit that gets it running on Claude Sonnet 5.6. The current Messages API call targets Claude Sonnet 4.6 with a thinking budget:

```python
client.messages.create(
    model="claude-sonnet-4-6",
    max_tokens=16000,
    thinking={"type": "enabled", "budget_tokens": 10000},
    messages=[{"role": "user", "content": "..."}],
)
```

Claude Sonnet 5.6 returns a 400 error for that `thinking` value. The working version changes the model ID, switches to adaptive thinking (the model determines when and how much to think), and adds an effort level:

```python
client.messages.create(
    model="claude-sonnet-5-6",
    max_tokens=16000,
    thinking={"type": "adaptive"},
    output_config={"effort": "medium"},
    messages=[{"role": "user", "content": "..."}],
)
```

Here `max_tokens` stays at 16000. Besides `"medium"`, the effort value can be `"max"`, `"xhigh"`, `"high"` or `"low"`. Since budgets have no fixed equivalent among these levels, the developer tests two or three.